`templates/CONTRIBUTING-skills.md` is a template in Anthropic's single-agent-loop-kit repository for settling who owns what in a single agent that many teams add to. The kit's upkeep step (Step 5) says to copy the file into the repo and adapt it. Its short version splits ownership between one small central team and the domain teams that own skills and tools.